**Model IDs with Claude apps gateway sign-in**

Signing in to a Claude apps gateway, Anthropic's self-hosted gateway, makes Claude Code send Anthropic model IDs by default, such as `claude-opus-4-8`. There is one exception. If the gateway lists a model only by its provider's ID, Claude Code sends that provider ID for the model. The exception dates from v2.1.354; before that version, Claude Code sent Anthropic IDs on this connection.